A logistics programmer is writing a Ruby function that Claude will call to look up the weather along delivery routes. The function cannot work without a place, while the temperature unit can be left out. He has been explaining this in code comments, along with the format he expects for the place.

The Anthropic Ruby SDK lets him state it in the schema. Inside a subclass of `Anthropic::BaseModel`, the class that defines structured input for tools and structured outputs, each field is declared with `required :name, Type` or `optional :name, Type`. A description is added to either kind with `doc:`.

```ruby
class GetWeatherInput < Anthropic::BaseModel
  required :location, String, doc: "The city and state, e.g. San Francisco, CA"
  optional :unit, Anthropic::EnumOf[:celsius, :fahrenheit], doc: "Temperature unit"
end
```

Here `location` must be provided, `unit` may be omitted, and the expected format sits next to the field it describes.